Having clicked Deploy in the Microsoft 365 admin center, Kwame wants proof that staff can really use Claude in Office before he closes the ticket. Seeing a success message in the admin console doesn't feel like enough to him.

For the Claude for Microsoft 365 add-in in Claude for Government, an early-access Office add-in for Excel, Word, and PowerPoint, the check is an end-to-end one. Kwame signs in as a user he assigned the add-in to, opens a file, and uses the **Claude** button on the **Home** tab to open the pane. He asks Claude a question about the open file and confirms that it answers. If the button isn't there yet, a deployment can take up to 24 hours to reach every assigned user, and the Office application may need a restart.